**Q: Wiping the history mid-task sounds risky. Did the agent in the Cookbook compaction demo actually finish its job?**

It did. In the Claude Cookbook demo published November 24, 2025, the agent completed all 5 support tickets without hitting context limits, even though its history was replaced by a summary twice. The demo used SDK-based automatic context compaction, the `compaction_control` parameter in the Anthropic Python SDK (0.74.1 or later).

Each ticket went through 7 steps: fetch, classify, research, prioritize, route, draft and complete. Compaction interrupted tickets partway, and the summaries recorded which steps were done and which remained. TICKET-5, for example, was at step 3 of 7 during the second compaction and was finished afterward. For Opus 4.6, server-side compaction is the recommended alternative.